Claude Skills are organized packages that give Claude specialized capabilities for specific tasks. Each Skill holds instructions, executable code and resources. A useful way to picture a Skill is as an "expertise package": Claude can discover which ones are available and load them dynamically, pulling in a Skill's full contents when it is relevant to the task. Generating an Excel file is one example of a job that a Skill covers.